**Q: Our claims sit in a data lake, partly as Parquet on S3, and we also get some CSV extracts. Am I right that the fraud-detection skill in anthropics/healthcare treats a warehouse or lake basically like any other SQL database?**

A: That's right. Its LOAD-CLAIMS guide regards a warehouse or lake as a SQL endpoint, so Claude asks which one you use (Snowflake, Databricks, Redshift or BigQuery) and requests a read role. Parquet on S3 or GCS is sampled with DuckDB's `read_parquet`:

```
duckdb -c "SELECT * FROM read_parquet('s3://…/*.parquet') LIMIT 100"
```

For CSV extracts, Claude asks where the files land and inspects their columns like this, with `<glob>` as the file pattern:

```
duckdb -c "DESCRIBE SELECT * FROM read_csv_auto('<glob>')"
```